**What schema does a tagged Go `int` field produce?**

*I like knowing exactly what gets generated. With the Claude Go SDK's tool runner, what does my tagged input struct turn into?*

The tool runner (beta) runs your tools automatically, and the SDK builds each tool's `input_schema` from the struct tags on the handler's input type. Take this struct:

```go
type CalculateSumInput struct {
	A int `json:"a" jsonschema:"required,description=First number"`
	B int `json:"b" jsonschema:"required,description=Second number"`
}
```

Field `A` becomes a property called `a`, its Go `int` type appears as `"integer"`, and its description is carried over. The `required` tag puts `a` in the `required` array. For a tool named `calculate_sum`, the result is:

```json
{
  "name": "calculate_sum",
  "description": "Add two numbers together.",
  "input_schema": {
    "type": "object",
    "properties": {
      "a": { "type": "integer", "description": "First number" },
      "b": { "type": "integer", "description": "Second number" }
    },
    "required": ["a", "b"]
  }
}
```